**The effective organization settings endpoint in the Claude Compliance API**

The Claude Compliance API has an endpoint named "Get effective organization settings", which retrieves the effective settings for an organization. It is a GET request, and the organization is identified in the path:

```
GET /v1/compliance/organizations/{organization_id}/settings
```

The endpoint returns a `SettingRetrieveResponse` object. "Effective" here means resolved: the object holds the settings that are in force for one organization at the time it is read, and each value reflects the enforced state. No setting appears more than once, and the settings keep a fixed order relative to one another. Limits that come from a member's role are not reflected in the response.

Four fields make up the object. The `type` field is optional and defaults to `"effective_organization_settings"`. The `organization_id` field is a string. The `settings` field is an array whose items can take many types, among them Boolean, Integer and String. The `api_keys` field is an array of objects.

That last array deserves a closer look, because its scope differs from the rest of the response. While the settings describe one organization, `api_keys` lists the Compliance API keys configured for the organization hierarchy. The keys are sorted by creation time in ascending order, so the earliest key comes first and the most recently created key comes last. The secret value of a key is never part of the response.